**Scope of the "Consumer Terms of Service Updates" support article**

"Consumer Terms of Service Updates" is an Anthropic support article about the changes that took effect on May 1, 2024. It summarizes them only at a high level, saying that they clarified how to pay for and manage a consumer subscription such as Claude Pro when it was purchased via an app. The complete wording is in the updated Consumer Terms of Service, which Anthropic encourages users to read in full.